**How do I detect that the Agent SDK compacted the conversation history?**

*Does it tell me, or does it happen silently? I use both Python and TypeScript.*

The Claude Agent SDK tells you with a compact boundary message, which indicates when conversation history was compacted. Its form depends on the language. In TypeScript it has its own type, `SDKCompactBoundaryMessage`. In Python it arrives as a `SystemMessage` with subtype `"compact_boundary"`. Since `SystemMessage` is also used for session initialization, check the subtype in Python rather than the class alone. You don't need partial message streaming to receive it, because the SDK yields every message type except `StreamEvent` when partial messages are off.